A session tools update on an idle multiagent Claude Managed Agents session changes the coordinator's `allowed_domains` and `blocked_domains` lists for `web_search` and `web_fetch`. The new lists apply to every thread from its next turn, because roster agents (those the coordinator delegates to) are bound by the coordinator's current lists. The update does not alter a roster agent's own lists, which remain as they were defined at session create.